**`specification/archived/<name>` after promotion to Core**

`specification/archived/<name>` is where a Model Context Protocol extension goes after promotion to Core under SEP-3392 (created 2026-09-25). The move does not happen when the promoting SEP reaches Final. At that point the text lands in the core draft, and the extension keeps its current stage until R, the core revision containing the feature, is released as Current. The archived copy carries a notice pointing to the core specification section and the SEP, and it keeps the extension's final revision as the definition for earlier protocol revisions. Every later change is a core specification change.